The weekly-report skill in Anthropic's StockPilot workshop materials (repository anthropics/cwc-workshops) prescribes how Claude should produce the inventory report. Claude is to write one Python script via code execution, and that script loads the CSV files once, computes everything and prints the report as markdown. The skill also sets a prohibition about individual products, which are identified by SKU: "Do not make per-SKU tool calls."